When a Zoom Team Chat integration breaks, the most frequent causes can be ruled out quickly, ahead of any deep debugging, with a brief set of preflight checks. The partner-built Zoom plugin for Claude, published in the anthropics/knowledge-work-plugins repository on GitHub, collects those checks in the file `skills/team-chat/RUNBOOK.md`, titled the Team Chat 5-Minute Preflight Runbook.